The release checklist at a fitness-app company has a step that reads "confirm manual edits to Claude's Slack settings are blocked." A developer wants to automate it with one more call in the CI job that already uses the Claude Tag API.

That step cannot be automated through the API. The block is Claude Tag read-only mode, and no Claude Tag API endpoint reads it or changes it. Checking the mode, turning it on and turning it off all happen in claude.ai, done by an organization owner.

The checklist should assign the step to an owner, who looks at **API / Terraform read-only mode** on the **Advanced** tab of Claude Tag's **Slack** page. The Claude Tag API itself is in beta and restricted to Claude Enterprise organizations.